# Briefing for a team upgrading to Claude Code 2.1.359

This briefing covers user-facing features whose availability or behavior changed in Claude Code 2.1.359 on January 5, 2027.

Two of the changes involve `ANTHROPIC_BASE_URL`, the variable that points Claude Code at a gateway. People signed in through the Enterprise Admin Console found cloud sessions, voice mode and claude.ai connectors off, and this held even for those who set `ANTHROPIC_BASE_URL` themselves. Separately, Claude in Chrome began following the organization's Claude in Chrome policy when `ANTHROPIC_BASE_URL` is set. Anyone with the variable set should expect that policy to govern Claude in Chrome.

Remote Control, which displays a session on a person's other devices, changed what it uploads. An edit began travelling as a diff with no whole copy of the file beside it. For git-ignored files, `claude remote-control` began attaching no whole-file git diff.

The `/insights` command changed in three ways. It became a built-in plugin, so a person who does not want it can turn it off in `/plugin`. Its findings and advice began appearing in the language set in `/config`. Each CLAUDE.md addition that it suggests began coming with an indication of where the addition should go.

Before the team meeting, ask each member which of these apply:

- Do you sign in through the Enterprise Admin Console?
- Is `ANTHROPIC_BASE_URL` set on your machine?
- Do you follow sessions through Remote Control?
- Which language is set in your `/config`?